A market-research startup has moved its competitor-report generator onto Managed Agents. The earlier version called the Messages API directly and lowered how hard Claude worked on formatting steps by slipping a small `system` message into the conversation. Now the team is hunting for the same switch in its agent sessions.

That technique is called per-message effort: a `role: "system"` message with empty `content` and a new level in `output_config.effort`. It is a beta feature of the Messages API on select models, enabled with the `mid-conversation-output-config-2026-07-01` beta header. Managed Agents doesn't offer it.

In Managed Agents, effort is chosen for a session by overriding the agent's model settings. The team can therefore pick an effort level for each report session through that override. Changing the level with a mid-conversation `system` message remains a Messages API capability.